**I've never registered anything with Zoom before. I know what kind of Team Chat integration I want, so what do I actually create, and where do my keys come from?**

Create a General App (OAuth) in Zoom Marketplace. The Team Chat get-started guide in the Zoom plugin, from Anthropic's knowledge-work-plugins repository, lists three setup actions in order: create that app, configure its scopes and feature settings, and then gather your credentials from the app config. The credentials include `ZOOM_CLIENT_ID` and `ZOOM_CLIENT_SECRET`. This setup is the guide's second step, coming after you choose between the user type (Team Chat API) and the bot type (Chatbot API). For more on the environment, the guide points to `concepts/environment-setup.md`.